Running Claude Opus 5 with legacy zero data retention (Legacy ZDR) does not mean the same arrangement extends to Claude Fable 5.2. Without express authorization from Anthropic, the newer model is unavailable under Legacy ZDR. An organization or workspace that calls `claude-fable-5-2` on the Claude API without the required retention receives a 400 `invalid_request_error`. What Claude Fable 5.2 requires is 30-day data retention.